A desktop fleet manager, Aisha, is planning a rollout across Mac, Linux and Windows laptops. Company rules require each process to start through a mandatory startup program, and her Windows pilot machines ran Claude Code without any visible complaint, so she is about to mark them as done.

She should mark them as unwrapped. Claude Code ignores `CLAUDE_CODE_PROCESS_WRAPPER`, the variable that names a corporate launcher (v2.1.208 or later), on Windows. The launcher contract depends on `exec`, the call with which the launcher replaces itself with Claude Code, and Windows doesn't support it. A Windows machine with the variable set runs every process without the launcher and keeps working; the only signal is a warning in the debug log.

Because Aisha's launcher policy covers Windows, the variable doesn't satisfy it there, and her plan needs to count those machines separately.